Deleting a transcript is something you have to do yourself when you work with stateful agent sessions on Claude Platform, because the transcript otherwise persists. The sessions in question belong to Claude Managed Agents, a beta feature identified by the beta header `managed-agents-2026-04-01`. On Zero Data Retention, abbreviated ZDR, the general answer for this feature is that it is ineligible. Only self-hosted Managed Agents under Legacy ZDR falls outside that rule.